`session.id` and `session.status` are available on the object returned when TypeScript code starts a Claude Managed Agents session. The call takes a reference to an existing agent, the ID of an environment, and an `async_tools` setting, which this example sets to `{ type: "enabled" }`.

```typescript
const session = await client.beta.sessions.create({
  agent: { type: "agent", id: agent.id, version: agent.version },
  environment_id: environment.id,
  async_tools: { type: "enabled" },
});
console.log(session.id, session.status);
```